**`parent_organization_member_removed`**

The Claude Compliance API uses this activity type, returned by `GET /v1/compliance/activities`, to record that a parent-organization admin role was removed from a user. Three string fields give the details:

- `parent_organization_id`: the parent organization whose admin roster was changed.
- `user_id`: the user whose parent-organization admin role was removed.
- `role`: the role the user held on the parent organization at the time of removal.